**Q: I moved abroad recently and still use the card from my old country, but I put in my new address when paying for Claude. It was declined. Does the country matter?**

Yes, and in two ways. Both the billing address of your payment method and its origin country have to be eligible for processing, which you can confirm against Anthropic's list of supported billing locations. The billing address also has to match the payment method's origin country. A card from one country paired with a billing address in another doesn't meet that second condition, so it could be a factor in your decline. Check the supported list first, then make sure the address and the card's origin country agree.